One request to the Claude beta Messages API can involve several sampling iterations, and usage can be inspected for each one separately. Every iteration gets an entry with its own cache statistics and input/output token counts, and the entry's `type` tells which kind it is. The possible kinds are:

```
BetaMessageIterationUsage
BetaCompactionIterationUsage
BetaAdvisorMessageIterationUsage
BetaFallbackMessageIterationUsage
```

The advisor type covers an advisor sub-inference iteration. This breakdown is the `iterations` field of `BetaUsage`, typed as `BetaIterationsUsage` or null.